A startup's first lawyer discovers that her AI vendor's contract says nothing about binding the companies it uses behind the scenes. She needs words to send back.

When flow-down language, which passes a vendor's commitments on to its suppliers, is absent, the `vendor-ai-review` skill in Anthropic's claude-for-legal repository has Claude produce a specific redline instead of a general warning. Its template reads:

> "Add to §[X]: Provider shall ensure that any third-party model providers, infrastructure providers, or subprocessors used in delivering the Services are bound by obligations with respect to [Customer Data / AI training / data retention / confidentiality] no less protective than those set forth in this Agreement, and shall be responsible for any breach of this Agreement caused by such third parties."

The clause binds the third parties through the Provider and makes the Provider answer for their breaches. It remains a draft for counsel's review.